A reported spend of `"0"` for a member can mean the reading is temporarily unavailable rather than that nothing was spent. A value such as `"12050.5"` is also normal: the figure is in minor currency units (cents for USD), and fractions of up to three decimal places appear because metered usage is not rounded to whole cents. Both behaviors belong to `period_to_date_spend`, the string in the Claude API's beta spend summary that holds the member's spend so far in the current period.